# Design note: wrapping the Claude API's service account removal call

An internal admin tool needs a function that removes a service account from a workspace. It will call Remove Workspace From Service Account in the Claude API's beta organization API: `DELETE /v1/organizations/service_accounts/{service_account_id}/workspaces/{workspace_id}`.

## Inputs

The function has two required string arguments, one for each path parameter: `service_account_id` for the service account and `workspace_id` for the workspace. It also takes the credential, which must be an OAuth access token with the `org:admin` scope and not an Admin API key.

Two further arguments stay optional because the matching headers are optional. `anthropic-version` is a single string, such as `2026-10-21`. `anthropic-beta` is an array of AnthropicBeta values, so the wrapper accepts a list for it.

## Retries

If a connection drops before a response arrives, the function sends the same request again. Removal is idempotent, meaning that a DELETE for a membership that has already been removed returns 200, so the retry needs no special handling for "already gone". A 200 doesn't always mean that the membership ended, though: against the implicit default-workspace membership, the call is a no-op.

## Errors

The wrapper passes both the HTTP status and the value of `error.details.error_code` to its caller. It recognizes three groups of failures:

- HTTP 403 with the code `sandbox_egress_restricted`, the one error code specific to this endpoint.
- HTTP 400, which the endpoint returns for an archived workspace.
- The general HTTP errors that any method of the API can return, which are forwarded unchanged.